**A filter that silenced a hook completely**

Marcus, a backend engineer, wanted a script to run when Claude Code finishes a turn, but only for TypeScript work. He added `"if": "Edit(*.ts)"` to his `Stop` hook, and the script never ran again.

A hook is a handler that Claude Code runs automatically at a lifecycle event. Its `if` field uses permission rule syntax, such as `"Bash(git *)"` or `"Edit(*.ts)"`, to narrow when it runs. Claude Code evaluates `if` on six events only: `PreToolUse`, `PostToolUse`, `PostToolUseFailure`, `PermissionRequest`, `PermissionDenied`, and `PreSkillShellCommand`. On any other event, `Stop` included, a hook that has `if` set does not run at all.

Marcus can remove the field from the `Stop` hook, or move the check to a supported event:

```json
{
  "hooks": {
    "PostToolUse": [
      {
        "matcher": "Edit",
        "hooks": [
          {
            "type": "command",
            "if": "Edit(*.ts)",
            "command": "/path/to/lint-check.sh"
          }
        ]
      }
    ]
  }
}
```